**Worked example: a design studio sets up its Claude Team plan billing**

Priya is an organization Owner for a design studio that uses a Claude Team plan. The studio's payment method is tied to her own name. At signup the studio was offered a field for a Tax or VAT (value-added tax) ID, an option that depends on location and that some organizations do not see. She left it blank. Now she wants two things: the studio's VAT ID on file, and the studio's name on invoices.

**Adding the VAT ID.** A Team plan accepts a new or changed Tax or VAT ID after signup. Priya navigates to Billing Settings and clicks "Update" next to the payment method. The payment update form has a field for the Tax or VAT ID, so she enters the studio's number there and saves.

**Setting the invoice name.** A business that wants invoices to show a name other than the one tied to its payment method uses a checkbox in Organization settings > Billing, and an organization Owner should be the one to check it. Priya holds that role. While updating the payment method, she ticks "Use a different name on invoices" and then types the studio's company name into the "Bill to" field, which is what puts that name on the invoice correctly.

**What to expect afterward.** The VAT ID that Priya saved counts for future billing cycles only. The studio's previously completed invoices stay as they were, since they cannot be updated retroactively.